Every half hour Hiro, who maintains an open-source charting library, refreshes GitHub to check whether the fixes his background Claude Code tasks submitted have passed their checks.

The answer is already in his terminal. In agent view, opened with `claude agents` and currently in research preview, a session linked to a GitHub pull request shows its number at the right edge of the row, colored by status:

| Color | Pull request status |
| :- | :- |
| Yellow | Waiting on checks or review, or checks failed |
| Green | Checks passed and no review is blocking |
| Purple | Merged |
| Grey | Draft or closed |

Yellow covers both waiting and failed checks, so it doesn't always mean the checks are still running. For a task that ends in a pull request, this label carries the result: Hiro reviews and merges the pull request when its number turns green.